An HR assistant has a flat onboarding PDF with a yes-or-no question and wants the mark to land in the square rather than across the word beside it. The line looks like this:

```
Are you a US citizen? Yes □  No □
```

FORMS.md, in the pdf skill of the research-agent demo in anthropics/claude-agent-sdk-demos, covers checkboxes on PDF forms without fillable fields. It tells Claude to look for the small square boxes (□), because those are the actual checkboxes to target, and notes that they may sit to the left or right of their labels. Claude is to distinguish label text such as "Yes" or "No" from the squares. The entry bounding box, the rectangle marking where data is added, should cover only the small square and not the text label.